Claude Fable and Claude Mythos models head the list of models subject to the Claude API's rule on accounts that aren't in good standing. The rest are Claude Opus 5.6, Claude Opus 5.5, Claude Opus 5, Claude Sonnet 5.6, Claude Sonnet 5.5, and Claude Haiku 5.5. On a request to any of them, the API can drop a thinking block (reasoning from an earlier turn) if another account produced it and is no longer in good standing. The request doesn't fail, and the model answers without that reasoning.